Handwritten repair tickets at a shoe cobbler's chain are transcribed, then sent to Claude with a schema dictionary so the reply comes back as JSON in a fixed layout. The call already passes an `output_config` holding an `effort` setting, and it stops working on the `anthropic` Python SDK 1.x.

In 1.x a JSON schema dict belongs under the `format` key of `output_config`, and `output_format={...}` is no longer the place for it. Because this call has an `output_config`, merge the format in so `effort` is kept:

```python
# 0.x
client.beta.messages.create(..., output_config={"effort": effort},
    output_format={"type": "json_schema", "schema": ticket_schema})

# 1.x
client.beta.messages.create(..., output_config={"effort": effort,
    "format": {"type": "json_schema", "schema": ticket_schema}})
```

A call with no `output_config` simply gains one. This rewrite is for dicts; a Pydantic class given as `output_format` to `parse()` or `stream()` stays as written.